# Code Review: One Thread Shared by Every User

This review covers a chat service built on message threads, the beta feature of the Anthropic Ruby SDK that keeps a conversation on the server. The submitted code was:

```ruby
THREAD = client.beta.messages.thread(
  model: "claude-sonnet-5-6",
  max_tokens: 1024,
  system_: "You are a concise travel guide."
)

def answer(text)
  THREAD.send_message({role: :user, content: text})
end
```

**The shared thread must go.** Each `send_message` sends its message alone and continues from the previous reply, so every user here joins one conversation. A thread also doesn't copy the objects it receives, and edits to them can show up in later requests, automatic resumes included. Build a separate thread and separate objects for each user.

**Move credentials to creation time.** The author plans to add per-call credentials and to use `thread.tool_runner` for the tool loop. When a tool runner is used, or a turn might be resumed by hand, credentials and MCP servers belong on the thread or runner when it is created. A resume reuses the params and `extra_headers` of the call that stopped, credentials among them, for that one request. Per-call values have to be passed again after any failed call or broken stream, and also when you pass a token or disable resumption.

**Be deliberate when changing values on a resume.** Each param is replaced separately, while `extra_headers` is replaced as a whole. Pass the new value to the resuming call or set it with `thread.update`, and do that before `thread.tool_runner` if a runner resumes. Assigning `runner.params` a value it already holds replaces nothing. A resume doesn't reuse `fallback_credit_token` or other `request_options`. The API can also reject a resume that changes request fields, including the user profile, workspace and MCP servers it uses.